# Test plan: header validation for MCP servers and intermediaries

These cases cover a deployment of the Model Context Protocol (MCP) Streamable HTTP transport, revision 2026-07-28, in which an intermediary (a proxy that routes or rate-limits by tenant) sits in front of a server. Headers such as `Mcp-Name` and `Mcp-Param-{Name}` mirror values from the JSON-RPC body.

**Server cases**

1. The body argument is `"Hello, 世界"` and the header is:

   ```text
   Mcp-Param-Greeting: =?base64?SGVsbG8sIOS4lueVjA==?=
   ```

   Expect a match. Values wrapped in the Base64 sentinel (`=?base64?` … `?=`) MUST be decoded before comparison, for `Mcp-Name` as well as `Mcp-Param-{Name}`.
2. An integer parameter appears as `42` in the header and `42.0` in the body. Expect a match, because servers SHOULD compare integers by numeric value and not as strings.
3. The header and body name different tools. Expect `400 Bad Request` and a JSON-RPC error with code `-32020` (`HeaderMismatch`); both are mandatory for servers.

**Intermediary cases**

4. The intermediary detects a validation failure. Expect an appropriate HTTP error status such as `400 Bad Request`, which it MUST return. Do not assert on a JSON-RPC error body, since intermediaries are not required to send one.
5. The request has no `MCP-Protocol-Version` header. Expect rejection. An intermediary enforcing policy on mirrored headers SHOULD verify that the stated version requires header–body validation, and SHOULD refuse the request when the header is missing.
6. The header names an older version without that requirement. Expect rejection again, as the intermediary should not trust unvalidated header values.